Finance at a landscaping-quote company asks which kind of job, small gardens or commercial grounds, makes the estimating agent work hardest. The developer's first proxy is a stopwatch around each run, which mixes model work with time spent in tools.

Better data is already flowing to the app. In Claude Managed Agents, Anthropic runs the agent loop, each run is called a session, and the client follows the session through an event stream. Usage lands on one event type in that stream: `span.model_request_end`.

So the developer adds a branch to the existing event loop that matches `span.model_request_end`, reads the usage from each such event, and stores it next to the job type and session ID. The other branches keep their own roles: `session.status_idle` and `session.status_terminated` decide when the loop stops, while `span.model_request_end` is where usage is read.